**`com.anthropic.models.models` params classes (Claude Java SDK)**

`ModelRetrieveParams` and `ModelListParams` in `com.anthropic.models.models` describe non-beta Models requests in the Java SDK. For Claude API version `2026-10-21`, these classes drop `betas()`, and `betas` and `addBeta` disappear from their builders. To send beta headers, use `client.beta().models()`, whose methods take the identically named classes from `com.anthropic.models.beta.models`.

```java
import com.anthropic.models.beta.models.ModelListPage;
import com.anthropic.models.beta.models.ModelListParams;

ModelListPage page = client.beta().models().list(ModelListParams.builder()
    .addBeta(beta)
    .build());
```